**Is programmatic tool calling always faster?**

*Q:* I heard programmatic tool calling cuts agent latency on the Claude API, so I plan to use it for everything, including a debugger that picks each next step from the previous output. Sound?

*A:* Not for that debugger. With programmatic tool calling, the model writes one script that makes a whole run of tool calls, and the model isn't sampled again until the script finishes. That pays off when the calls need no reasoning in between. It also has a fixed overhead, so two kinds of job gain little: those with only a few small calls, and those where each call depends on reading the last result. Your debugger is the second kind.